**Choosing both a primary model and a Haiku model on Google Cloud**

Picking the main model and the Haiku model at the same time is a way to tailor Claude Code on Google Cloud's Agent Platform (the service previously known as Vertex AI). Each choice is an Agent Platform model ID placed in its own environment variable. The primary model goes in `ANTHROPIC_MODEL`, and the Haiku model goes in `ANTHROPIC_DEFAULT_HAIKU_MODEL`, as in this PowerShell version:

```powershell
$env:ANTHROPIC_MODEL = "claude-opus-4-8"
$env:ANTHROPIC_DEFAULT_HAIKU_MODEL = "claude-haiku-4-5@20251001"
```